Every time a client call finishes, a consultancy's billing engineer needs a database row recording who hosted it, how long it ran and how many people attended. The Zoom plugin in anthropics/knowledge-work-plugins, a partner-built Claude plugin for Zoom integrations, shows such a handler in its "Minutes Calculation for Billing" guide. `handleMeetingEnded(payload)` runs on the `meeting.ended` webhook event, reads `payload.object`, and inserts eight fields for billing. Most are renamed on the way in: `duration` is saved as `durationMinutes`, and `id` as `meetingId`.

```javascript
async function handleMeetingEnded(payload) {
  const { object } = payload;
  await db.meetings.insert({
    meetingId: object.id,
    uuid: object.uuid,
    topic: object.topic,
    hostId: object.host_id,
    startTime: object.start_time,
    endTime: object.end_time,
    durationMinutes: object.duration,
    participantCount: object.participant_count
  });
}
```

The stored duration matters because the guide describes Meeting SDK billing as host minutes, based on meeting duration and not participant count.